Seeing `code_execution_20260120` as the caller tag in a Claude API response is expected even when the request declared the `code_execution_20260521` tool, because response blocks always use that tag regardless of the declared version. Code that inspects the caller should therefore look for `code_execution_20260120`. On the request side the versions don't need to match: `allowed_callers` takes both `"code_execution_20260120"` and `"code_execution_20260521"` as interchangeable values, and a request with either tool version satisfies a tool listing either one.